An organization that wants to take a credential out of a Claude Tag Bundle, along with the host access that came with it, sends an HTTP `DELETE` request to `/v1/organizations/claude_tag/bundles/{bundle_id}/credentials/{credential_id}`. The two identifiers deserve a check before the request goes out, because a deleted credential cannot be brought back. In the Claude API, this beta organization endpoint is named Delete Bundle Credential.